Both the teacher and the student hear something after a student message is flagged. An alert appears in the app for the teacher, with email notification under the control of site or district admins. The student gets a direct response, possibly with resources or recommendations, from Claude-powered student AI tools that are separate from the moderation layer. Beyond those two steps, each district's own policies and protocols determine the process. This is the post-flag sequence on MagicSchool, a K-12 AI platform.